The scaffold density cap is a limit in the English language arts (ELA) reference of `k12-lesson-differentiation`, Anthropic's agent skill for adapting a lesson into below, at and above proficiency tiers. It holds embedded scaffolds, meaning supports printed on the task itself, to 1–2 per task. The reference explains the limit by saying that over-scaffolding shifts cognitive load toward navigating supports instead of engaging with text or writing, and it describes this as "equally harmful as under-scaffolding."